After a DevOps engineer routed the desktop app's coding sessions through his company's startup script, every reply began failing for lack of credentials, although he hadn't touched the gateway.

Claude Desktop on 3P behaves this way with a corporate launcher, the organization's program that starts Claude Code. Code sessions keep using the provider and endpoint from Claude Desktop's configuration, but Claude Desktop hands Claude Code neither an inference credential nor `inferenceCustomHeaders` when the launcher starts it.

His launcher has to set a credential in Claude Code's environment. For a gateway, that can be `ANTHROPIC_AUTH_TOKEN`; for another provider, it is the variable that the provider's credential uses. The launcher must also pass on the `ANTHROPIC_BASE_URL` that it receives, or put the gateway's address in its place. To confirm the fix, he starts a Code session and sends a message.